**Usage tiers and Azure hosting: two checks for fast Opus requests**

Which usage tier is the organization in, and where is the deployment hosted? Both questions got new answers on October 15, 2026. The Start, Build and Scale tiers each came to include a default fast mode rate limit for the model, and Claude in Microsoft Foundry began offering the feature for deployments hosted on Azure. These two changes applied to fast mode on Claude Opus 5.5.